**Q: I'm new to this and handle bookings for more than one company in quinbook. How do I sign in to the Quinbook plugin for Claude, and am I stuck with one company?**

You sign in through OAuth, a standard authorization flow, using your own quinbook credentials. As for the second part, you aren't limited to a single company: the Claude marketplace listing for the Quinbook plugin describes it as multi-tenant via `me_switch_company`. Multi-tenant means the plugin can work with more than one company, and `me_switch_company` is the name the listing gives for the mechanism that switches between them.